**I've used the Anthropic TypeScript SDK for Messages for a long time, but never the organization side. What are the calls for creating a service account and enumerating all of them?**

Service accounts are an organization resource, reached through `client.organization.serviceAccounts`. The property is camelCase in TypeScript, while the URL segment is `service_accounts` with an underscore.

```ts
// POST /v1/organizations/service_accounts -> ServiceAccount
client.organization.serviceAccounts.create({ ...params });

// GET /v1/organizations/service_accounts -> ServiceAccountsPageCursor
client.organization.serviceAccounts.list({ ...params });
```

To create one, pass a params object to `create`, which posts to /v1/organizations/service_accounts and returns the `ServiceAccount`. To enumerate them, call `list` with a params object; it issues a GET on that same path, and its return type is `ServiceAccountsPageCursor`.